`ant beta:memory-stores create` is the preview `ant` CLI command for making a Managed Agents memory store, a persistent store shared across sessions. The "Agents that remember" workshop creates one named "cwc-memory":

```bash
MEM=$(ant beta:memory-stores create --name "cwc-memory" \
  --description "My CwC attendance and resources" --format json | jq -r .id)
```

The Console offers the same thing at `https://platform.claude.com/workspaces/<workspace>/memory-stores`, where pressing **New Memory Store** asks for a name and a description.